The Active/Inactive Host Report appears among the Zoom REST API endpoints in the Reports reference of the partner-built Zoom plugin for Claude, which is part of the GitHub repository anthropics/knowledge-work-plugins. According to the reference, it is retrieved with:

```bash
GET /report/users
```

Unlike the meeting and webinar report paths in the same file, this path has no ID placeholder in it.